**Q: How do I create, list, edit and delete mention groups in a Zoom Team Chat channel?**

Two paths handle this, as listed in the Team Chat reference of the partner-built Zoom plugin for Claude (anthropics/knowledge-work-plugins). The collection path lists a channel's mention groups with GET (`getChannelMentionGroup`) and creates one with POST (`createChannelMentionGroup`). The path ending in `{mentionGroupId}` targets a single group: PATCH updates it (`updateChannelMentionGroup`) and DELETE deletes it (`deleteAChannelMentionGroup`).

```
GET    /chat/channels/{channelId}/mention_group
POST   /chat/channels/{channelId}/mention_group
PATCH  /chat/channels/{channelId}/mention_group/{mentionGroupId}
DELETE /chat/channels/{channelId}/mention_group/{mentionGroupId}
```

The segment is spelled `mention_group`, singular and with an underscore. All four Zoom Team Chat API operations belong to the Chat Channel Mention Group tag.